Gaining Compliance API access today can reveal who vouched for a security control earlier, before you had that access. A key with `read:org_audit`, or with both `read:compliance_org_data` and `read:compliance_user_data`, can read the attesting person's user ID in current claude.ai Security posture results. Handle that ID as personal data. It arrives in the results endpoint's `attested_by` field, where the endpoint returns it.